Tidying up the wording of a summary before resending it is off limits with on-demand compaction, a beta feature of the Claude API. The summary arrives signed, and the application stores and replays it unmodified: the `type: "compaction"` marker, the text in `content`, and the `signature`. Each follow-up request holds one copy, neither zero nor two, and still needs the beta header `compact-2026-09-04`, not only the request that asked for the summary. This three-field object is the `compaction` block.